A developer is porting a recipe-import app from the Claude API to a Microsoft Foundry deployment hosted on Azure. In the original app, Claude trimmed long blog pages down to ingredients and steps before the text entered the context window, using `web_fetch_20260318`. Does that carry over?

It does not. Foundry deployments hosted on Azure support only `web_fetch_20250910`, the basic version of the web fetch tool that Claude uses to retrieve webpages and PDFs. Dynamic filtering, in which Claude writes and runs code to filter fetched content, is unavailable there, as are response inclusion and cache bypass.

The port needs the tool's `type` changed in the Messages API request:

```json
{"type": "web_fetch_20250910", "name": "web_fetch"}
```

To keep long pages from consuming too many tokens, the developer can set the `max_content_tokens` parameter on the tool, which limits how much fetched content is taken in.